"ello frien" is what a greeting card maker finds in the logs after asking Claude for a verse, and she suspects that the connection is dropping letters.

Nothing is lost. In a streamed Claude Messages API response, content arrives through `content_block_delta` events. Each one holds a `delta` with its own `type`, plus an `index` naming the `content` block that the delta updates. Text blocks use the delta type `text_delta`:

```sse
event: content_block_delta
data: {"type": "content_block_delta","index": 0,"delta": {"type": "text_delta", "text": "ello frien"}}
```

As the example shows, a fragment can begin or end partway through a word. Her code should check that `delta.type` is `text_delta` and append `delta.text` to the block at that `index`. The `index` matches the block's position in the final Message's `content` array, so `0` means the first block.